The sole maintainer of an open-source hotel-search server for the Model Context Protocol (MCP) has users on many different AI applications, none of which he controls. He wants assistants to fix their own wrong inputs, yet he hesitates to ship anything that would require those applications to update first.

According to MCP proposal SEP-1303 (created 2025-08-05, status Final), he can make the change on the server alone. Servers that return input validation failures as Tool Execution Errors give models better self-recovery and keep working with all existing clients. In practice, when a `tools/call` argument fails validation, he stops sending a Protocol Error such as `-32602` "Invalid params". He returns a `result` with `"isError": true` and a `content` item of type `text` explaining the problem, which the model can see and act on.

SEP-1303 records the design as accepted; he should consult the current MCP specification for authoritative requirements.